"Implement from a screenshot and self-check" is a Claude Code prompt library entry that asks Claude to build a design and compare its own output with the original. Paste, drag, or @-mention the design image, then send:

```text
implement this design, then take a screenshot of the result, compare it to the original, and fix any differences
```

The prompt needs a way for Claude to render and screenshot the result. The Desktop app has this built in. In the terminal, install the Chrome extension or a Playwright MCP server.